If Claude is registered with a connector through a client ID and secret typed into the developer portal, those credentials play no part in auto-connect sign-ins. The developer's next step is a message to `mcp-review@anthropic.com` that gives the name of the listing and the exact URLs of its servers, and never the secret itself. Auto-connect is Claude's name for Enterprise Managed Auth, a Team and Enterprise plan feature.